An indie developer updated his server so that his chess-analysis board opens next to the Claude chat automatically. The board still appears among the messages, and Claude shows no expand button above it.

The board is a view, a rendered instance of his MCP App's UI. On the server he set `preferredDisplayMode` to `fullscreen`, but the view's script still passes this second argument to the MCP Apps SDK's `App` constructor:

```js
{ availableDisplayModes: ["inline"] }
```

That list declares the modes the view supports. Without `fullscreen` in it, the view doesn't support the mode, so it stays in the conversation whatever `preferredDisplayMode` says. Because the board works in both modes, he lists both:

```js
{ availableDisplayModes: ["inline", "fullscreen"] }
```

On the web and in Claude Desktop, `fullscreen` covers both the side panel and full screen. An occupied panel or a narrow window can still keep the view inline.